**Q: Our Claude Code config for Agent Platform sets `ANTHROPIC_DEFAULT_SONNET_MODEL` and nothing for Opus. The built-in primary model is Opus, so do we end up on it anyway?**

No, with one exception. On Google Cloud's Agent Platform (formerly Vertex AI), a deployment that steers the default through `ANTHROPIC_DEFAULT_SONNET_MODEL` and has no `ANTHROPIC_DEFAULT_OPUS_MODEL` keeps that Sonnet model as its default. For example:

```bash
export ANTHROPIC_DEFAULT_SONNET_MODEL='claude-sonnet-5'
```

The exception is `enforceAvailableModels`, the setting that limits startup model checks and their fallback to models permitted by your `availableModels` list. When it's on, this rule doesn't apply. The distinction affects cost, because Opus models have a higher per-token price than Sonnet models. Run `/status` and check the `Model` line for the resolved model.